Claude Code 1.0.18 added the `--add-dir` CLI argument, which specifies additional working directories. It also added streaming input support without requiring the `-p` flag, and the environment variable `CLAUDE_BASH_MAINTAIN_PROJECT_WORKING_DIR`, which freezes the working directory for bash commands. Later, version 1.0.42 added tilde (`~`) expansion support to the `/add-dir` command.